The customer of a kitchen-remodeling planner changes her mind about countertops after a layout helper has already worked through the measurements. The developer's workaround starts a second helper and resends every dimension and earlier decision.

Claude Managed Agents (beta) makes that repetition avoidable. A subagent, an agent that the session's lead delegates to, works in a persistent thread. The lead can message a subagent it called earlier, and that subagent retains everything from its previous turns. A short follow-up such as "switch to quartz and recheck the overhang" goes to the helper that already holds the room's details.

The thread stays available until it is archived, and idle threads count toward the session's limit of 25 child threads at a time. Threads in a workflow run (a background program that runs many agents) differ: the lead can't send them follow-ups.